**Worked example: pricing a security analysis workload on Claude Mythos 5**

Suppose a verified security team sends Claude Mythos 5 a total of 20 million input tokens and receives 2 million output tokens. Prices on Claude Platform are quoted per MTok, meaning per million tokens.

*Base rates.* Claude Mythos 5 charges $10 / MTok for input and $50 / MTok for output.

- Input: 20 × $10 = $200
- Output: 2 × $50 = $100
- Total: $300

*Through the Batch API.* Batch requests get a 50% discount on input and on output, so the same token counts cost $100 plus $50, or $150.

*With prompt caching.* Caching has its own rates on Claude Mythos 5: a 5-minute cache write is $12.50 / MTok, a 1-hour cache write is $20 / MTok, and a cache read is $1 / MTok, which is 10% of this model's base input price. Assume that, without batching, the 20 million input tokens split into 1 million written to the 5-minute cache, 15 million read from the cache, and 4 million of ordinary input.

- Cache writes: 1 × $12.50 = $12.50
- Cache reads: 15 × $1 = $15
- Ordinary input: 4 × $10 = $40
- Output: $100
- Total: $167.50

Using the 1-hour write for that same million tokens raises the write line to $20 and the total to $175.

*On a different model.* Claude Fable 5.2 lists lower base rates of $8 for input and $40 for output per MTok. The same uncached, unbatched counts come to $160 plus $80, or $240, against $300 on Claude Mythos 5.